**One message is enough to schedule recurring work**

To have Claude repeat a task for a channel, put the whole request into a single message addressed to @Claude. Tell it which material to read and what it is looking for there. Say what the post should contain and how it should be formatted, give a day and a time, and explain how to handle a run with nothing to report. A message with those parts is how a routine gets set up in Claude Tag.